**We mostly buy AI tools from vendors, so I assumed our whole company is simply a "deployer" under the EU AI Act. Can I set that once in the ai-inventory skill and be done?**

No, that is the assumption the skill is built to prevent. The ai-inventory skill in Anthropic's claude-for-legal repository (ai-governance-legal plugin) exists to enforce one idea: "role and tier are per-system, not per-company." A single organization can be the provider of System A, the deployer of System B and the importer of System C. According to the skill, each combination triggers a different set of obligations under the AI Act. The role and the risk tier are therefore assessed and recorded separately for every system in the inventory.